**Claude Code keeps compacting my conversation on its own when a session gets long. How do I stop that?**

That's auto-compact, controlled by the Boolean setting `autoCompactEnabled`. It defaults to `true`, so Claude Code compacts the conversation whenever context approaches the auto-compact window, the level of context fullness at which compaction kicks in. To stop it, put this in any settings file (user, project, local or managed):

```json
{
  "autoCompactEnabled": false
}
```

You can also run `/config` and toggle **Auto-compact**, which writes the key to your user settings. Turning it off disables idle compaction as well, while the manual `/compact` command remains available.